The StockPilot `supplier-selection` skill from Anthropic includes an example shape for the ranking script it asks Claude to write:

```python
import csv
sku = "SKU-0057"
catalog = [r for r in csv.DictReader(open("/mnt/user/data/supplier_catalog.csv")) if r["sku"] == sku]
suppliers = {r["supplier_id"]: r for r in csv.DictReader(open("/mnt/user/data/suppliers.csv"))}
# join, normalize, score, sort — print the winner as JSON
```

`csv.DictReader` reads both files. `catalog` is a list of rows filtered to one SKU (product identifier), and `suppliers` is a dictionary keyed by `supplier_id`. The closing comment names the steps left to write.